**Q: Once Claude is hooked up to my Lifesight workspace, what can I actually look into? And do I have to learn some query syntax first?**

You ask in ordinary language. The Lifesight connector, listed in the Claude marketplace, links Claude to your workspace in Lifesight, a marketing measurement platform, and lets you explore it through natural-language questions. The topics it covers are channel contributions, saturation, causal attribution, geo experiments, creative and tactic spend, data-source health, spend anomalies and saved plans. So you could ask Claude how much each channel contributed, whether any spend looks anomalous, or which plans have been saved. What comes back depends on the models, experiments and data sources present in that workspace.